A translation agency's project bot used to reach its glossary server with a fixed token. The server now offers OAuth at the same address, and the developer has been creating a second set of stored logins per translator just to hold the new entry.

In Claude Managed Agents (beta), a vault holds one end user's credentials, and each credential has a key: `mcp_server_url` for MCP credentials, or `secret_name` for environment variable credentials. Archiving a credential frees its key for a replacement in the vault:

```
POST /v1/vaults/{id}/credentials/{cred_id}/archive
```

The developer archives the old `static_bearer` credential, which purges its secret payload, and then adds an `mcp_oauth` credential with the same `mcp_server_url`. Each translator keeps a single vault. The same two steps apply to reusing a `secret_name`. If only a secret value had changed, updating the existing credential would have been enough.